# Continuous and Binary Endpoints Compared in the Clinical Trial Protocol Skill

The clinical-trial-protocol skill, published in Anthropic's anthropics/healthcare repository, has Claude gather different inputs for its Step 4 sample size calculation depending on the type of primary endpoint. It recognizes three types. A continuous endpoint is a mean change or score change. A binary endpoint is a proportion, success rate or response rate. A time-to-event endpoint measures survival or time to progression, and the skill remarks that this type is possible but not commonly used as a primary endpoint in Phase 2/3. The first two types compare as follows.

| | Continuous | Binary |
|---|---|---|
| Example | "Mean change from baseline in systolic blood pressure" | "Proportion of participants achieving treatment success" |
| First input | Expected effect size (mean difference between groups) | Expected proportion in the control group |
| Second input | Expected standard deviation | Expected proportion in the treatment group |
| How values are entered | The user confirms or replaces figures shown from similar trials | Each proportion is a number from 0 to 1, such as 0.60 for 60% |

The remaining questions are the same for both types. Claude asks for the study design, which is either superiority (showing the intervention is better than control) or non-inferiority (showing the intervention is not worse than control). Superiority is the default.

Both prompts also list three optional parameters: alpha, the Type I error rate, at 0.05; power at 0.80; and expected dropout rate at 0.15. Claude asks whether the user wants to customize them, with No as the default answer. A user who says yes is asked for each parameter.